# Glossary: terms in a Compliance API remote session transcript

These terms apply to `GET /v1/compliance/apps/sessions/remote/{session_id}/messages`, the Compliance API endpoint that gives Claude Enterprise organizations the transcript of a remote (cloud) session.

**`content_unavailable`**: A per-message flag. It is `true` when none of the message's content can be returned, for example because the content exceeds size bounds.

**`data`**: The array of messages, one of three top-level keys. A message looks like this:

```json
{
  "id": "csev_01HjKmNpQrStUvWxYzAbCdE2",
  "role": "user",
  "created_at": "2026-07-01T17:04:05Z",
  "content": [{"type": "text", "text": "...", "truncated": false}],
  "sent_by_user_id": null,
  "content_unavailable": false
}
```

**`next_page`**: The top-level pagination key, which is `null` on the last page.

**Reference**: A `sha256:<hash>:<path>` value that replaces a long text argument in a `tool_use` block's `input`. It appears in some organizations, when Claude sends text to a connector through a file. The `tool_result` ends with one text entry per reference. The entry can be missing, for example after a denied call, a stop by the user mid-run, an edit before sending, or a run on a self-hosted runner pool. File uploads and attachments use such references too, with no entry.

**Saved connector result**: Connector output that Claude stored in a file. The `tool_result` shows the path and a short preview, then one or more `[Text from file <path>]` entries. These can be absent, for example when the result was too long to show in the conversation.

**`sent_by_user_id`**: On agent-owned sessions, the user who sent a user message, if one is attributable. It is `null` on assistant messages and in every other case.

**`session`**: The top-level envelope of session metadata.

**`truncated`**: A per-block flag, `true` when `tool_use_input_max_bytes` or `tool_result_max_bytes` cut the block off.